**Directing an Enterprise organization's traffic**

Without an agreement or customer instruction saying otherwise, Anthropic may send commercial traffic to select countries in the US, Europe, Asia and Australia. An organization that would rather pick the destination can do so through traffic routing location selection, available to Enterprise Plan users on usage-based billing. Storage remains in the US. Anthropic may additionally process data in countries where it or its affiliates operate when carrying out internal processes such as incident response, product support or safety-related review.